Helping developers integrate with Airwallex capabilities is the stated aim of one connector in the Claude marketplace. It pursues that aim by putting sandbox testing tools, API references and Airwallex's documentation within Claude's direct reach. The connector that supplies these three things is the Airwallex Developer MCP server, where MCP stands for Model Context Protocol.